A consistency proof links two checkpoints of an organization's Access Transparency transparency log, a beta feature of Anthropic's Compliance API. Checkpoints are signed statements that commit to all entries so far. Given an earlier one that the customer saved and a later one, the proof shows that the later checkpoint extends the earlier purely by appending, with nothing removed or changed between them. This protection against a rewritten history rests on the checkpoints the customer keeps.